**Q: Does `cowork_remote` always mean somebody opened Cowork on the web or a phone? I'm labeling rows from the Claude Compliance API.**

That label would be too narrow. On a remote (cloud) session, `product_surface` identifies the product that created the session:

- `cowork_remote`: Cowork in the cloud. It includes sessions started on claude.ai web or mobile, cloud runs of Cowork scheduled tasks, and sessions that a chat in the unified Claude experience continues in.
- `claude_tag`: Claude Tag sessions started in Slack.
- `claude_projects`: sessions in the new projects experience.

The field can also be `null`, and new values may ship, so give your labeling a fallback that passes unknown values through. The remote session endpoints serve only Claude Enterprise organizations, and coverage of some products is in beta.